# "Bring what you can" or "Start fresh": deciding after a Claude Enterprise domain claim

When a Claude Enterprise admin claims your company's email domain, your personal Claude account on that domain will close and can't exist next to the Enterprise workspace. You pick one of two options, and both are final: moved data can't go back to a personal account, and Start fresh can't be undone. These questions lead to the right one.

**Has your organization turned on HIPAA readiness or customer-managed encryption keys (CMEK)?**
If so, "Bring what you can" is unavailable and starting fresh is the only path. Export your data before the deadline if you want a copy, knowing that the export leaves out copies of your artifacts and the original files you uploaded. Your subscription is handled the same way as in any other domain claim.

**Do you want your existing data at work?**
Choose "Bring what you can," which moves it into the Enterprise workspace. You need a seat in the organization, which your admin provides. Not everything travels: custom skills, Claude Docs, Cowork tasks in the cloud, and connected apps are among the items left behind. Save those first, and read the list of what will and won't move that appears before you confirm.

**Do you want your old conversations to become organization data?**
Whatever moves is accessible to the organization in the same way as the rest of its data. The Primary Owner can export it, for example, and the organization's data retention policies govern it.

**Would you rather move nothing?**
Choose "Start fresh." None of your data enters the Enterprise workspace. The personal account closes, and its data is deleted per Anthropic's data retention practices.